**Briefing: Rillet on Claude Marketplace**

*What it is.* Rillet is an agentic ERP, meaning an enterprise resource planning system in which AI agents take part in the work. It is powered by Claude, and its Claude Marketplace listing presents it as "the agentic ERP built for humans and AI agents to run finance together."

*How Claude fits in.* Claude connects directly to Rillet. Through that connection, AI agents get the context and the tools they need to reason, to execute multi-step accounting workflows and to take action. The listing states that each answer and each action is grounded in four things belonging to the customer's company: its live ledger, its transactions, its contracts and its accounting policies. It adds that humans retain control.

*What leadership would see.* One of the listed uses is board-ready reporting. Agents can be asked to produce financial statements, look into variances, and explain both what changed and why it changed. According to the listing, any number in that reporting can be traced to the ledger.

*How it is bought.* Rillet is available through Claude Marketplace. A customer that is eligible can put a portion of its Anthropic commitment toward the purchase. The option is conditional on eligibility and concerns a portion of the commitment. The listing invites organizations to get in contact to find the right path for them.